**Submitted the wrong prompts? Cancel the Claude batch in Rust**

Noticing a mistake in the prompts just after submitting them to Claude's Message Batches API leaves a batch that could take up to 24 hours on unwanted work. A Rust program that kept the batch's `id` can cancel it with one awaited call in the Anthropic SDK. The call goes through the same handle that created the batch and is named `batches.cancel`.

```rust
let batches = client.messages().batches();
let batch = batches.create(requests).await?;
// the prompts turn out to be wrong
batches.cancel(&batch.id).await?;
```